An agent job misbehaves only on the CI server, and Elena's own log statements show nothing about what the underlying Claude Code process is doing. She wants diagnostics saved in a file that she can collect after the run.

The TypeScript Agent SDK provides two options on `query()`. `debug` is a boolean, `false` by default, that enables debug mode for the Claude Code process. `debugFile` is a string, `undefined` by default, that writes debug logs to a specific file path.

Elena needs only the second, because setting `debugFile` implicitly enables debug mode:

```typescript
import { query } from "@anthropic-ai/claude-agent-sdk";

for await (const message of query({
  prompt: "Fix the failing lint step",
  options: { debugFile: "/tmp/agent-debug.log" },
})) {
  console.log(message);
}
```

When she wants debug mode without choosing a log path, she sets `debug: true` instead.